**Q: I handle operations rather than code. Can a customer's Enterprise Frontier Safeguards eligibility be removed without calling the API?**

Yes. Open the customer's user profile in the Claude Console and turn off **EFS eligible**, which removes the eligibility mark for Enterprise Frontier Safeguards (EFS). Do this after the customer's traffic has been moved off EFS, so confirm with your engineers that the reroute is finished.

Should your team prefer automation, the API removes the mark as well. The request is the one documented for removing the zero data retention (ZDR) mark, and it's identical for EFS. One caution applies to both routes: the same mark covers ZDR, so leave it on for a customer you'll serve with ZDR. Afterward, have someone retrieve the user profile and check `programs.efs`.